# Pull request: move the feedback digest to Claude Haiku 5.5 at low effort (Python SDK)

**Why now**

We deliberately left speed alone until this point. The digest prompt was first developed with no restrictions on model or prompt, so we have seen what top-quality summaries look like and can compare against them. Had we chased latency, the time the model takes to process a prompt and generate output, from the start, we might never have found that level.

**Why the model comes first**

Anthropic's Claude models vary in capabilities and performance characteristics, and picking the one that matches a use case's needs for speed and output quality is one of the most direct ways to cut latency on the Claude API. Store managers wait on screen for this digest, so speed weighs heavily, which points to Claude Haiku 5.5.

**The change**

```python
import anthropic

client = anthropic.Anthropic()

def digest(feedback):
    message = client.messages.create(
        model="claude-haiku-5-5",
        max_tokens=1024,
        output_config={"effort": "low"},
        messages=[
            {
                "role": "user",
                "content": f"Summarize this customer feedback in 2 sentences: {feedback}",
            }
        ],
    )
    return next(block.text for block in message.content if block.type == "text")
```

**Notes for reviewers**

- Effort is set inside `output_config` on the Messages API request.
- Please don't shrink `max_tokens` to fit two sentences. The 1024 is there to give thinking some room.
- The return statement looks through `message.content` for the first block whose `type` is `"text"` and hands back that block's `text`.

**Before merging**

Read the new summaries next to the ones from the unconstrained version and confirm that the quality still meets our needs.